Sending a `compaction` block to the Claude Messages API makes the API disregard all content blocks placed before it. The block is the summary created by threshold compaction, a beta feature (header `compact-2026-01-12`, edit `compact_20260112`). Because of this rule, a client may keep its original messages in the list and rely on the API to remove the compacted content. For applications with async tools, keeping the messages is the only choice that is always safe, since a tool call can still be running at the `compaction` block.